**How are the technical checks and the competitor results scored in an `/seo-audit` report?**

In the output of the `/seo-audit` skill from Anthropic's marketing plugin, each technical SEO check appears in a table with Check, Status and Details columns, and the status is Pass, Fail or Warning. The competitor comparison summary uses a different layout that ends in a winner:

```
| Dimension | Your Site | Competitor A | Competitor B | Winner |
|---|---|---|---|---|
```

The skill asks for rows on six dimensions: keyword count, content depth, publishing frequency, backlink signals, technical score and SERP (search results page) feature presence.